**What goes in the beta header on a certificate lookup**

While reviewing a teammate's pull request, Hannah, a DevOps consultant, sees Terraform code that reads a tunnel's CA certificate with no beta flag set anywhere. She wonders whether it is missing the header value for tunnels, and where an extra value would go if her client needed one.

Nothing is missing. The `anthropic_beta_tunnel_certificate` data source in the Anthropic Terraform provider (public beta) always sends `mcp-tunnels-2026-06-22` in the `anthropic-beta` header, so nobody has to list it by hand.

For further values there is an optional argument, `betas`, of type List of String. Its entries are sent in the `anthropic-beta` header in addition to two other things: the always-sent `mcp-tunnels-2026-06-22` and the provider's own `betas`. Setting `betas` on the data source adds to those values rather than replacing them. Since the argument is optional, Hannah can approve code that sets only `certificate_id` and `tunnel_id`.